Before moving a veterinary clinic's scheduling agent onto the company's Kubernetes cluster, its developer lists what the agent depends on. It keeps notes about recurring patients in a memory store, and it books appointments through a tool that the developer defined personally, which Claude Managed Agents (beta) calls a custom tool.

The candidate host is `cma-sandboxes`, Anthropic's Helm chart that gives each session a pod of its own. Those sandbox pods run the `ant` CLI worker, and the two dependencies fare differently there:

- **Memory stores** are supported, with the default sync settings.
- **Custom tools** are not supported.

The patient notes would carry over, but the chart's pods can't serve the booking tool. As the agent is designed today, the chart doesn't fit it. An agent that uses memory stores and no custom tools avoids this limit.